# Checklist: plan the time shape of a cost query

Run through these checks before calling the Claude API's Get Cost By Dimension endpoint (`GET /v1/organizations/analytics/cost`, in beta).

**Do you need time buckets?** The `data` array contains a row for every combination of `group_by[]` dimensions with usage or cost in the range. Setting `time_bucket_width` to `1d`, `1h` or `1m` produces those rows per bucket and makes the `ending_at` parameter required. With neither grouping nor buckets you get one row. `order_by` and `order` decide the sequence, and rows split out by `cost_type` or `token_type` remain adjacent and rank together.

**Where does each row end?** A row's `ending_at` is an exclusive RFC 3339 UTC timestamp. With buckets it is the end of the row's bucket. Without them the report covers whole hours, so the field is your requested `ending_at` rounded down to the hour. If you sent none, the earlier of now and `starting_at` plus 31 days is rounded down instead.

**Are you grouping by claude.ai Project?** The `claude_project_id` dimension (Claude Enterprise only) and Project tags restrict the range and bucket width. Here `cost_type` and `token_type` do not count as other dimensions.

| Grouping | Limits | Parent organization's API key |
|---|---|---|
| Only `claude_project_id`, Project tags, or both | At most 3 days with `1h`, at most 6 hours with `1m` | `claude_project_id` with daily buckets or none; no Project tag grouping |
| `claude_project_id` or a Project tag plus any other dimension | Daily buckets or none, an `ending_at`, and at most 3 days | Not allowed |